**Failing a request when an image would be resized**

Code that relies on pixel coordinates from the Claude API can be thrown off when a large image is downscaled without notice, because the coordinates then describe the smaller version. A developer can have such a request fail with a 400 that states the size that fits, then resize the image and send it again. The switch lives on the image block, as the `oversized_image` key of the `transformations` object with the value `"error"`, written in JSON as:

```json
"transformations": {"oversized_image": "error"}
```